A city's public library wants reading-group questions for its whole fiction collection, with about 10 million input tokens and 2 million output tokens expected. There is no rush, and the developer must present a figure for a Sonnet option and an Opus option.

The Message Batches API fits an unhurried bulk job, since it bills at 50 percent of standard API prices. Rates are per MTok, or million tokens:

| Models | Batch input | Batch output |
| --- | --- | --- |
| Claude Sonnet 5, Sonnet 5.5, Sonnet 5.6 | $1 / MTok | $5 / MTok |
| Claude Opus 5.5, Opus 5.6 | $2 / MTok | $10 / MTok |

At those token counts, any of the three Sonnet versions comes to $10 plus $10, or $20. Either Opus version comes to $20 plus $20, or $40. Claude Opus 5 is not in the $2 / $10 group; it costs $2.50 / $12.50.